**How many people to onboard to Claude Design at a time**

No strict limit caps the number of users a Team or Enterprise organization can onboard to Claude Design at once, but Anthropic advises widening access gradually for quality and adoption. It starts with 2–4 trusted designers and design leads, who build the design system and product templates and review output for brand consistency. The whole design team follows and stress-tests the system. Product managers, UX researchers, and adjacent functions come third, and the entire organization or chosen departments come last. These stages make up the recommended four-phase rollout.